If an agency that a team never listed publishes something material and the regulatory digest overlooks it, Anthropic's claude-for-legal guidance places the fault in configuration rather than in the feed. Coverage is something the deploying team asserts through its watchlist, which should be revised whenever the team's footprint shifts. In the Reg Monitor Managed Agent template, that watchlist is the `## Regulators we watch` table, read by the `materiality-filter` worker from the regulatory-legal configuration.